A newsroom tool uses an agent that reads drafts freely but needs an editor's go-ahead before overwriting a file. The developer is building the editor's queue and has to separate finished actions from those still waiting.

Claude Managed Agents tool-use events carry two fields for this: the top-level `evaluated_permission`, which is the outcome of the permission check, and `evaluation`, which names the policy behind it. The two fixed policies each produce one pairing:

| `evaluation` | `evaluated_permission` | Meaning |
|---|---|---|
| `{"type": "always_allow"}` | `"allow"` | The call ran. |
| `{"type": "always_ask"}` | `"ask"` | The call is paused for your approval. |

With `read` resolved to `always_allow`, its `agent.tool_use` events go into the history. With `write` resolved to `always_ask`, its events go into the queue, and the editor's decision is sent as a `user.tool_confirmation` event. On `agent.custom_tool_use` events, `"allow"` means the call is yours to run.